**Decision guide: how to configure Workload Identity Federation**

Workload Identity Federation (WIF) lets workloads reach the Claude Platform with short-lived credentials instead of static API keys. An organization adopting it has several practical choices to make.

**Connecting a first workload?** Use the Claude Console. It offers a guided setup flow for workload identities that checks each step as it goes. The final step is a test command that confirms the workload is able to authenticate. A setup guide is also available for each identity provider.

**Operating at scale?** Use the Admin API. Federation configuration is fully programmatic, and new Admin API endpoints, announced on June 17, 2026, can create and update the following:

- issuers;
- service accounts, which give each workload its own identity on the Claude Platform;
- federation rules, which bind an external identity to a service account.

**Managing the organization itself without static keys?** WIF is compatible with the Admin API for organization management.

**Limiting what a workload can do?** Federation rules can be configured for least-privilege access, and fine-grained scopes are the means of doing so.

**Still dependent on existing API keys?** A single cutover is not required. API keys work alongside WIF, so migration can proceed one workload at a time: one workload can be connected through WIF while the others continue to use their keys.